**Two responders got emergency cap raises last night. One already had a personal limit, and the other was on our Claude Enterprise default. Same rollback for both?**

No, each rollback follows the member's state before the raise. For the responder with a personal limit (a per-user override), restore the value you recorded beforehand by writing it back with `POST /v1/organizations/spend_limits`. For the one who had no override, delete the new one with `DELETE /v1/organizations/spend_limits/{spend_limit_id}`. That member then inherits their group, seat-tier or organization default again, and is unlimited if no level has a default. Both Spend Limits API calls need an Enterprise Admin API key with `write:spend_limits`.

If either person joined an incident-responders group for broader access, remove that membership in the same pass with `DELETE /v1/organizations/rbac_groups/{rbac_group_id}/members/{user_id}`.